**Claude with Google Cloud's Vertex AI: the shape of the course**

Claude Academy offers a course titled "Claude with Google Cloud's Vertex AI". It is organized as eight modules, taken in this order: Accessing Claude with the API, Prompt evaluation, Prompt engineering techniques, Tool use with Claude, Retrieval Augmented Generation, Features of Claude, Model Context Protocol, and Agents and workflows. A final assessment follows the last module.

Assessment runs through the whole course. Each of the eight modules closes with its own quiz, and the final assessment quiz brings the total to 9. A completion badge is listed at the very end.

The opening module, Accessing Claude with the API, starts with accessing the API and Vertex AI setup, then moves to making a request. After that come lessons on multi-turn conversations, system prompts, temperature, response streaming, controlling model output and structured data. The module's quiz, which is quiz 1 of 9, is listed at 5 minutes.

Prompt evaluation is the second module and the next stop after that quiz. Its lessons describe a typical eval (evaluation) workflow, show how test datasets are generated, and cover running the eval. Two grading lessons complete it, one on model based grading and one on code based grading. In this course, then, evaluating prompts is taught before prompt engineering techniques, which form the third module.